# Controller and Processor Roles in Claude for Work

Two terms describe how responsibility for data is divided between Anthropic and an organization that uses Claude for Work: "Controller" and "Processor." The Controller is the party that keeps control of the data and says how it may be used. The Processor is the party that handles the data on the Controller's behalf.

A Claude for Work account is an account on the Team plan or the Enterprise plan. A commercial customer creates it, and Anthropic's Commercial Terms of Service govern it. Under those terms, the customer that creates the account is the Controller of the data submitted by its Users, the people who use Claude as members of the customer's team.

Anthropic occupies the other role. As Processor, it acts on behalf of the customer, and two limits define its work: it processes the data only as the customer instructs, and it does so in order to provide the Claude service. If a company puts its staff on the Team plan, the company is the Controller of what those staff members submit, and Anthropic is the Processor. The same division holds for a company on the Enterprise plan.

The scope of this arrangement matters. It belongs to Anthropic's commercial products, a group that includes Claude for Work and the Anthropic API. Anthropic's consumer products are covered separately. These include Claude Free, Claude Pro and Claude Max, along with Claude Code when it is used from an account on one of those plans. A person on a Pro or Max plan should therefore not assume that the Controller and Processor roles described for Claude for Work apply to their account.